**When the supplier's name is only half remembered**

A purchasing assistant at a bicycle distributor, Leila, needs to find a supplier in the company's DualEntry books. She remembers roughly how the name sounds but not how it was spelled when someone entered it.

The DualEntry plugin for Claude suits this problem because, according to its Claude marketplace listing, it can fuzzy-match customers, vendors and accounts. Fuzzy matching means finding close matches and not only exact ones, so Leila can give her best version of the vendor's name in the conversation.

The plugin's tool list includes two tools for entities, `search_entities` and `save_entity`, and it also includes `list_companies`. Access through the plugin is governed by Leila's existing DualEntry role and permissions.